The nightly billing job at a small logistics firm has become slow, and Hannah, its only backend engineer, has little time to hunt for the cause. She would like Claude to work from detailed data about where the program spends its time and to keep refining the code without her directing every step.

The Claude marketplace listing for the CodSpeed plugin describes this use. It says the plugin can "give Claude granular profiling context to pinpoint bottlenecks and autonomously iterate on performance via the CodSpeed MCP server." Profiling context is fine-grained information about how code behaves as it runs, and a bottleneck is the part that holds the rest back. The route is the CodSpeed MCP (Model Context Protocol) server, through which the plugin works. By the listing's account, that context lets Claude locate the slow spots and then iterate on performance autonomously.